A domain verified in Claude's Identity and access settings is something an admin needs in place before connecting PingOne or PingFederate to Claude. The account type matters too: Team plans and Enterprise plans qualify, and a Console organization qualifies when it has a parent organization. These are the organizational prerequisites for single sign-on (SSO) to Claude with Ping Identity.